**Use this workspace exclusively for one of your customers**

**Use this workspace exclusively for one of your customers** is a Claude Console checkbox for platforms that offer Enterprise Frontier Safeguards (EFS) to their customers. It needs at least one user profile, so create the customer's user profile first. Ask your Anthropic account team if the checkbox is still missing afterward. If the Console lacks the **Add user profile** control, create the user profile with the API.